Marisol is the only designer at a small scheduling startup, so she covers both ends of a feature. At the start she sorts what customers said in interviews, and at the end she writes up the finished screens so that the two engineers know what to build. Both write-ups are done by hand from old templates.

The Design plugin for Claude Cowork ships with a skill for each chore. `/research-synthesis` clusters interview transcripts into themed findings with supporting quotes. `/design-handoff` turns a design into a developer handoff spec.

Marisol adds the Design plugin, uses `/research-synthesis` after her interviews and uses `/design-handoff` once the design is ready for the engineers. The plugin also has skills for design critique and accessibility review. Where an admin manages plugins and Design isn't available yet, interview synthesis still works from a plain prompt.